Launch planning for a bookstore's recommendation chatbot is stuck on a dependency: the task "store encrypted copies of conversations" is marked as blocked until someone provisions an encryption key, and marked as finished once a bucket is registered. Both markings are wrong.

The chatbot uses Claude on Google Cloud's Agent Platform, and the task refers to Enterprise Frontier Safeguards (EFS), a beta feature that holds encrypted copies of covered prompts and responses in the project's buckets. The beta data controls API, called on the Claude API, sets the Cloud Storage buckets. Cloud KMS keys are set through the same API but are optional, so the missing key blocks nothing.

Registering the bucket does not finish the job either. EFS leaves a configured bucket unused until the project is opted in, a separate step described in the setup guide from the Anthropic account team. The plan needs an opt-in task after the bucket task.